**Q: Everyone says `medium` for Claude Sonnet 4.6. When would I pick something else?**

`medium` is the recommended effort level because it balances speed, cost and performance for most applications, but three other levels cover different needs. You select one with `output_config.effort`, which sets how many tokens Claude Sonnet 4.6 spends on a response.

- Pick `low` for high-volume or latency-sensitive workloads, such as chat and non-coding uses where faster turnaround is the priority.
- Pick `high` for complex reasoning and for tasks where quality outweighs speed or cost. This is also what Claude Sonnet 4.6 uses when you set nothing.
- Pick `max` when the task requires the absolute highest capability and token spending is unconstrained.